`AnalyticsPluginClaudeCodeMetrics` and `AnalyticsPluginCoworkMetrics` are two objects in the Claude organization Analytics API that describe a single plugin's activity on a given day, the first in Claude Code and the second in Cowork. Both expose the same field:

```
distinct_session_plugin_used_count: number or null
```

It gives the number of distinct sessions (Claude Code sessions or Cowork sessions, respectively) in which the plugin was invoked. On aggregated rows where a distinct count cannot be computed, the value is null.